**The four admin controls for Claude business plans**

When Anthropic brought Claude Code, its coding agent, into the Claude Team and Enterprise plans on August 20, 2025, it also announced four administrative controls: self-serve seat management, granular spend controls, usage analytics and managed policy settings. Anthropic said it built them to give organizations the visibility and management capabilities needed for employees to work productively with Claude. Each one answers a different administrative question.

The first question is who has access. Self-serve seat management handles it through the admin panel, where an admin purchases new seats, directly manages how seats are allocated and provisions users.

Cost is the second question. With granular spend controls, an admin sets spending limits at the organization level and also at the level of the individual user.

Third comes the question of how the coding agent is actually used. Usage analytics show Claude Code analytics within Claude, with metrics such as lines of code accepted, suggestion accept rate and usage patterns.

The last question concerns the rules that Claude Code users work under. Managed policy settings let an admin deploy settings to all Claude Code users and enforce them, so that the configuration matches the organization's internal policies. Tool permissions, file access restrictions and MCP server configurations are among the settings that can be managed this way.